Tool calls from the local Microsoft 365 connector in Claude Desktop on 3P can fail with `AADSTS53003` on a tenant that requires a compliant device. One cause is a browser sign-in that lacks the device identity, which follows an unrecoverable error in the OS identity broker while `microsoftAuthBroker` is at `auto`. A browser that carries the device identity avoids the error. Because the connector keeps using the browser flow until the app restarts, repair takes two steps: fix the broker requirement that failed, and then restart Claude Desktop.